**My status line runs git on every refresh and my monorepo is huge. Is there a smarter way?**

Cache the results. A Claude Code status line script, the shell command whose output appears in the bar at the bottom of the terminal, runs frequently during active sessions. Commands such as `git status` and `git diff` can be slow, and large repositories make that worse, so running them on every invocation repeats the same expensive work again and again.

The remedy is to write the git information to a temp file, read that file on most runs, and call git again only periodically, once the file has aged out. A refresh every 5 seconds is what Claude Code's own caching example uses.